During a code review, a senior engineer notices that a junior's MCP server merely decodes incoming tokens and trusts whatever they say. Nothing confirms who signed them, whom they were meant for, or whether they have expired.

The TypeScript example in MCP's authorization tutorial for protocol version 2026-07-28 does this validation with the `jose` library. It builds a key set from the `jwks_uri` in the authorization server's metadata, then verifies each JWT against it:

```typescript
const jwks = createRemoteJWKSet(new URL(String(oauthMetadata.jwks_uri)));

const { payload } = await jwtVerify(token, jwks, {
  algorithms: ["RS256"],
  issuer: ISSUER,
  audience: MCP_SERVER_URL.href,
  requiredClaims: ["exp"],
  clockTolerance: 30,
});
```

`jwtVerify` checks the signature, issuer, audience and lifetime. `ISSUER` is the exact `issuer` from the metadata, and `MCP_SERVER_URL` is the MCP server's URL. The algorithm and audience need changing if the authorization server uses other values.